When a task is meant for one particular group rather than for you alone or for the whole team, ask Claude where that group already talks among itself. In Claude Tag, that means the group's private channel. It sits between the other two options: a DM suits work that is yours only, and a public channel suits work anyone on the team could use.